Kwame supports a sales operations group. They have asked for an automation that fires when a record is saved in Salesforce, and he would like to describe it in words from his Claude Code session.

The Salesforce Development plugin includes a skill for this, named `automation-flow-generate`. It generates Salesforce Flows, and it does so by using the MCP tool `execute_metadata_action`. The skill's description in the Claude marketplace says to use it when the user asks to create, build or generate a flow. The flow types that it names include Screen, Autolaunched and Record-Triggered flows, the last covering before-save and after-save. Kwame's request matches the Record-Triggered type. With the plugin installed and a Salesforce DX project open, he asks in natural language to create a Record-Triggered flow and says whether it should be before-save or after-save.